**Who sends the retry after a refusal?**

When Claude declines a request, the application is not limited to passing that outcome along, since the request can be tried again on a different model. A team building on the Claude API decides where that second attempt lives: on the server side, or in client code that checks for the `refusal` stop reason. Both routes send the request to what is called a fallback model. If Resumable Messages (beta) is enabled, its own steps for refusals apply.